To save a client some effort, a developer at a warehouse robotics support tool starts assembling an AWS setup package by hand: a template found in Anthropic's documentation, plus a note on where to paste the tool's organization ID and the client's user profile ID.

None of that is needed. For an Amazon S3 customer-held bucket with Enterprise Frontier Safeguards (EFS), the customer runs only the file from the Create in AWS step of the **Connect storage** dialog box. That step's commands already carry the platform's organization ID and the customer's user profile ID.

The developer drops the hand-built package and has the client run the dialog box's file with that step's commands. The CloudFormation template and Terraform file shown in the documentation are review copies, and a setup made from them fails **Test setup**.